**Q: Clawifi plugin: what does it do?**

According to its listing in the Claude marketplace, Clawifi is an "Agent-native internet gateway" for working with web content. The listing names six operations: search, fetch, scrape, crawl, map and extract. All six are described as going through the Clawifi API, which the listing calls hosted. The full description of the plugin, which is made by ReARC Labs Inc., is one sentence: "Agent-native internet gateway: search, fetch, scrape, crawl, map and extract web content through the hosted Clawifi API." Search is therefore only one of the capabilities claimed for Clawifi, alongside fetching, scraping, crawling, mapping and extracting content from the web.